An HR coordinator named Adaeze hears a colleague in sales mention a Claude plugin that scores leads inside a spreadsheet. Her own Google Sheets track onboarding dates and training sessions, and she assumes the plugin is meant only for sales or marketing staff.

The plugin is Autosheet, and its Claude marketplace listing describes a wider audience. It says: "Teams use Autosheet wherever work lives in a spreadsheet: accounting, finance, HR, inventory, education, and more." HR is named directly, and the list is left open. By the listing's account, what those teams share is that their work sits in a spreadsheet.

Adaeze would use it the same way as her colleague. She gives Claude a prompt and a Google Sheets URL or ID, and Autosheet launches an agent on that spreadsheet and returns the result. It works with any spreadsheet she can edit.